**Q: What time do Claude Security's recurring scans run? I assumed it was nightly and wanted to plan merges around it.**

There is no nightly run or any other fixed schedule. Once a project's first scan (the baseline scan) has finished, Claude Security checks for new commits and scans the changes regularly. How often it does so depends on how risky and how complex those changes are, so there is no set hour to plan around.

The length of a follow-up scan isn't fixed either. It varies with the repository and with the actions that the scanning agent takes during that run. Claude Security is in beta and available to users on Enterprise plans.